A running result is what represents a slow tool call when async tools are in use on the Claude API. Claude can request several tools in one response, and the application returns the results together in a single `user` message. With async tools, the slow call still has a result in that message, but it is a running result rather than the call's outcome. The outcome follows in a later message.